On Monday morning a marketing manager at a logistics firm notices that one of his Reply.io campaigns has sent nothing. He also owes his director a comparison of three campaigns and wants to retire an old one.

All three jobs fall within Reply.io MCP for Claude, the plugin that connects a Reply.io account to Claude. It lets users start, pause and archive sequences, and figure out why one isn't sending, so he can ask Claude about the silent campaign directly. It also lets users pull sequence stats and compare performance across sequences, which gives him material for the director; the tool `reply_compare_sequence_performance` is among those the plugin lists. Retiring the old campaign means archiving it, and the plugin's listing says Claude checks with the user before a high-impact action such as archiving a sequence.